**Four PDF chores, with and without the PDF.net plugin for Claude**

The Claude marketplace listing for the PDF.net plugin argues that working with PDFs can be slow, and it points to four habits as the cause. It then says that pdf.net puts all of this work in one chat. The table sets each habit the listing names beside the feature the listing describes for the same job.

| Job | The slow way, according to the listing | What the plugin offers |
|---|---|---|
| Editing | Converting the file to Word | Editing the PDF in place, such as changing text, fixing dates and filling forms, with no conversion to Word and back |
| Merging | Switching tools | Merging up to 20 PDFs |
| Translating | Paying extra | Translating full documents while keeping the layout |
| Finding a file | Digging through folders | A directly connected pdf.net library that the plugin can organize into folders |

The last row depends on the library connection. The listing says the user's pdf.net library stays connected, which removes the need to re-upload files every time and leaves them "one message away."

Conversion to Word still exists in the plugin, as a feature of its own. Besides merging, the plugin can split a PDF by page range, compress PDFs, and convert them to Word, Excel or PowerPoint. The difference in the first row is that an edit does not require that conversion.